A supply chain analyst at an industrial pump maker spends hours lining up files that arrive on a timer with records pulled from live systems. She wants orders, stock and purchasing in one place before any analysis begins.

In the Claude for Manufacturing plugin, available on the claude.com marketplace, that job belongs to the data-consolidate skill. It joins the plant's scheduled exports and connector data into one working dataset. The data it covers includes ERP items (ERP being the enterprise resource planning system, here NetSuite or Infor M3), sales orders, production work orders, purchase orders, inventory and routings.

Both of her feeds qualify. The plugin works with Oracle NetSuite and Infor M3 once they are connected, and it runs on scheduled file exports when a system has no connector at all, so data-consolidate can join her timed files with her connected data.